**`requires_action` after a stop: budget versus other stops**

`requires_action` on an idle event after a stop means that a call waits on you, and what follows depends on the stop. In Claude Managed Agents (beta) with async tools:

* **At the budget:** After your answer, the script continues or the server ends it. `budget_reached` follows once no script is open.
* **At any other stop:** No later idle event has the stop's own reason, and a subagent's thread doesn't terminate. The agent can continue after your answer or message.